A developer builds a warehouse assistant in which Claude calls a stock-lookup tool. To keep stored history tidy, her code pulls the readable text out of each reply, discards the rest, and sends that trimmed version back on the next request.

That cleanup step has to go. In the Messages API, a response's `content` is an array of blocks, and it can hold `thinking` blocks and `tool_use` blocks as well as text. When the content goes back as an `assistant` message, it should be unchanged. During tool use, those `thinking` and `tool_use` blocks must go back exactly as they came.

With the Anthropic Python SDK, where `response` is the result of `messages.create` and `messages` is the history list, she appends the whole array:

```python
messages.append({"role": "assistant", "content": response.content})
```

The interface can still show warehouse staff only the text, provided the history sent to the API keeps every block.